**Roles compared in the Claude Code Migration Kit**

Anthropic's Claude Code Migration Kit divides a language migration among agents with different permissions and model tiers. Its CLAUDE.md notes that token spend concentrates in loops and says "blast radius decides the tier, not task prestige."

| Role | Model tier | Note on the tier |
|---|---|---|
| Rulebook authorship and amendments | Largest available model | One-time work, and every error replicates into every translated file |
| Skeptic reviewers | Largest or mid | Depends on gap complexity |
| High-volume translation implementers | Mid or small | Two reviewers and a compiler stand behind them |
| Fixers | Mid | The compiler is the real referee |

Permissions differ as well. Reviewers are adversarial and read-only: two per unit of work, in separate contexts, assume the work is wrong and touch nothing. Each finding must cite a rule or a source line. When the two disagree, a third reviewer rules, and its default is not-confirmed. Fixers change code, but they apply confirmed findings only.

One restriction covers implementers, reviewers and fixers alike. The rulebook, the document of translation rules, is read-only inside any loop, so these roles cite it and never edit it. Amendments are queued for the human and applied between batches, on the principle that "the graded party does not relax its own grader."

The final choice of tiers belongs to the human. That model plan is set at the feasibility gate, in the Model plan section of prompt 00, and it binds prompts 01 through 06, which receive the chosen tiers as explicit `[model]` placeholders. Running subagents on an untriggered default is a process violation, and it is logged in the Deviation log section of RULEBOOK.md.